**Truncated turns in an agent's logs**

If logs show Claude API attempts finishing with `stop_reason: max_tokens`, the output cap is cutting them short. A cap of 64,000 covered nearly everything Anthropic observed: just 7 turns out of roughly 18,000 exceeded it, with no increase in cost per solved task, in internal and directional tests. The parameter to set to 64,000 is `max_tokens`.